A help desk technician gets a ticket from a sales manager whose assistant conversations vanished from PowerPoint after Office updated on his Windows PC. The technician's habit with misbehaving add-ins is to wipe the cache and start fresh.

With Claude for M365, that habit would cause the real loss. When a Microsoft 365 update on Windows (such as Version 2608 or 2609) opens the add-in on empty storage, nothing has been deleted. The earlier data is still on the device, in the folder that Office used before. The add-in can't reach that folder, and support can't restore the data into the add-in.

Clearing the Office add-in cache deletes the earlier data, so neither the technician nor the manager should clear it. The better route is for an IT administrator to restore the earlier store on the affected PC, by swapping its folders in.